On long-horizon coding tasks, spending less on the Claude API means accepting somewhat fewer passing solutions. Anthropic's published measurements found a single-digit loss in pass rate, a few points, for every level stepped down, in exchange for a much cheaper task. Paying for the very highest levels multiplied the bill and returned only a small improvement. The level in question is effort (`output_config.effort`, available on Claude models that expose an effort parameter), and coding differs here from research work, where the curve was nearly flat. Because the curve depends on both workload and model, measure it locally.